**Timeline: how Capitec came to rebuild internet banking with Claude Code**

This sequence follows the Claude customer case study on Capitec, the South African bank. Claude Code is the coding agent used in the rebuild.

- **A few years before the case study.** Systems built for perhaps five or ten million clients were carrying 26 million and reaching their limits.
- **After the move to Amazon Web Services (AWS).** The month-end outages stopped. Group CIO Andrew Baker said that 70% of engineering time still went to audits, support and uptime, which left roughly one day a week for product development.
- **Start of 2026.** Convinced that AI could change that balance, Capitec chose six experiments. It could run none of them until it had worked out how to let a model near production systems without risking a database-driven outage.
- **The experiment is defined.** Internet banking, the app-first bank's second digital channel, became one of the six. Each year Capitec had resolved to fix it and had never found the people. The condition was that a single engineer would rebuild it with Claude Code, so the bank could learn what one person and a coding agent could do together.
- **Week one.** The engineer, who had never seen the codebase, questioned whether the mission was possible. He then attached the repository to Claude Code and began working through it.
- **Within four months.** He had chosen a framework, planned how to take the system apart, and decided to retire the old internet banking APIs in favor of the app's more modern backend. The build reached staff pilot.
- **Toward release.** Six engineers hardened the build for release in November 2026. "The engineering challenge was easier than the human challenge," Baker said. "We weren't braced for the fact it was going to be successful."